A `document` content block whose source type is `file` brings an uploaded PDF or text file into a Claude Messages API request. Its `file_id` is the ID returned by the Files API upload, here `uploaded.id`. The block sits in the user message beside a `text` block that carries the question. This Python example uses the Anthropic SDK.

```python
response = client.messages.create(
    model="claude-opus-5-6",
    max_tokens=16000,
    messages=[{
        "role": "user",
        "content": [
            {"type": "text", "text": "Summarize the key findings in this report."},
            {
                "type": "document",
                "source": {"type": "file", "file_id": uploaded.id},
            }
        ]
    }],
)
```